**If my `PermissionDenied` hook returns `retry: true`, Claude just gets told to repeat the refused call, correct?**

That isn't what it says in Claude Code 2.1.331. The release changed the message that a `PermissionDenied` hook's `retry: true` passes to Claude. Claude is now told to make the refused call again only if the user asked for that call.

So the retry instruction carries a condition. For a call that the user requested, `retry: true` invites another attempt. For a call that the user never asked for, it does not. Hook authors who wrote their logic around an unconditional retry should review it against this wording.